**Chunking and embedding: steps one and two of RAG**

Chunking is the first step of a retrieval-augmented generation (RAG) pipeline, which supplies Claude with relevant text from a document. It breaks the source document into manageable pieces called chunks. A report with a Medical Research section and a Software Engineering section, for example, can become two chunks, one per section. Embedding generation is the second step: each text chunk is converted into a numerical embedding, which is a list of numbers produced by an embedding model.